**`mock-recordings/` and `ADOPT.txt`**

`mock-recordings/` is a folder under the results directory of `claude plugin eval` (Claude Code v2.1.269 or later). It holds each answer given by a `type: agent` mock, the kind of MCP mock in which the judge model answers as the server. Answers are saved only when the run completes without an error or abort. `ADOPT.txt` in that folder lists every recording and the `.replay/<server>/` directory, beside the originating mock, where it should be copied.